Retrying every 5xx response is a policy that wastes attempts on one class of Compliance API error. When a 500 is deterministic, no number of retries changes the outcome, and the response says so in a header. Integrations built on the Anthropic SDK get the correct behavior with no extra work. Those using a generic HTTP retry library must read the header themselves and skip the retry when they find `x-should-retry: false`.